Two questions sit in a pull request for a family-tree app whose desktop and phone versions each hold their own tokens. Once a background renewal of someone's Claude login is rejected, what should the fresh login ask for, and who kicks it off?

For Sign in with Claude, a beta that might not suit production use, a refresh that fails with `invalid_grant` means the user is signed out. The new sign-in should include offline access, the approval that lets an app keep its access. A sign-in without it makes no sign-in connection, the lasting link that yields new ID tokens without another sign-in.

As for who starts it, the user does. A sign-in with offline access ends that user's tokens on other devices, so the desktop version should show a sign-in button and leave the timing to the person researching their ancestors.